AI Fluency for Students, a Claude Academy course, moves through its material in a set order. It begins with the 4D Framework. Next it explores two roles that AI can play for a student, as a learning partner and as a career planning tool. The final part discusses what it means to be "the human in the loop."